A session, in Claude Managed Agents (beta), is a running agent instance that performs a task within an environment. Sessions are long-running and resume cleanly after a pause. Three things are stored server-side for each one: the conversation history, the sandbox state and the outputs. Transcripts persist until you delete them, and sessions can be deleted at any time through the API.